Both `external_key.*` and `external_storage.*`, two families of organization webhook events on Claude Platform (beta, Claude API), come without a test event. The key family, which concerns customer-managed encryption keys, is started only by a real refusal from your key management service (KMS). The storage family, which concerns buckets used as customer-owned storage, is started only by the check that Anthropic runs on buckets once a day.